A new "$512M" matched to revenue when the user meant gross profit is "a quiet disaster", in the words of Anthropic's deck-refresh skill, which uses that figure as an illustration. The risk arises when someone hands over only new values with no indication of what they replace, so Claude is told to confirm the mapping before any change. Numbers may also come as an Excel upload, where the columns need confirming, or as a pasted mapping from old to new, the least ambiguous form. Claude finds out which applies by calling `ask_user_question` in the skill's first phase.